Each morning, the developer of a fantasy-football recap writer resumes a Claude Code session with the Bash sandbox turned on, and more than once he has been forced back through the browser sign-in for the Claude API.

His login is an OAuth profile from `ant auth login` in the `ant` CLI, and its token is short-lived. A call made inside Claude Code's Bash sandbox cannot save a renewed token, and the user may then have to sign in again. To avoid that, he checks the `expires` time shown by `ant auth status`. If it has passed, he types this in Claude Code before any sandboxed call runs:

```
! ant models list
```

The `!` prefix runs the command outside the sandbox, where `ant` can save the renewed token.